An eval validates only the traffic class it covers, a traffic class being a distinct Claude API workload such as an interactive path or a nightly job. In the `/claude-api cost-optimize` workflow, tradeoff levers (budgets, effort, model choice, multi-model architectures) on paths outside the eval's coverage are marked "needs an eval before applying", just as they would be in a project with no eval at all.